Before handing a shift-schedule app to a restaurant group, Marcus wants proof that it opens next to the chat with no click. He has just changed his server and needs a quick, repeatable check.

His MCP App's server now returns this on the content item of the view's `ui://` resource in the `resources/read` result:

```json
"_meta": { "ui": { "preferredDisplayMode": "fullscreen" } }
```

To test the preference on the web or in Claude Desktop, he starts a new conversation and asks Claude to open the app. The view, one rendered instance of the app's UI, opens in the side panel, and its `displayMode` is `fullscreen`. That value is expected, because Claude reports `fullscreen` for the side panel too. The test assumes that the side panel exists, and it isn't available in every organization or conversation. The field is an extension that other hosts shouldn't be expected to read.